**I've always stress-tested new components on the nastiest inputs first. Same approach for a router that picks between a small and a big Claude model?**

That habit backfires here. A difficulty router decides per request whether the work needs the big model. Give it a benchmark made only of hard cases and the evaluation defeats itself: everything routes to the big model, and you pay the routing overhead for nothing. The result tells you little about whether the router would save money in production.

The router's savings exist only on the full traffic distribution, which includes the requests that don't need the big model. Benchmark it on that full frame, and treat any projected savings as paper-only until the router's difficulty predictor has been tested.